When a pilot ends, the operations engineer at a car-sharing service wants a shell one-liner, and later a Go job, that strips every extension from the pilot's Slack configuration for Claude. His first attempt sent no list at all, and nothing happened.

In the Claude Tag API (beta, Claude Enterprise organizations only), these extensions are the plugins of a Bundle, the configuration attached to Slack channels or workspaces. Omitting `plugin_ids` from Update Bundle Plugins leaves the list untouched. Clearing it takes an explicit empty list:

```json
{"plugin_ids": []}
```

The CLI form is `--plugin-id '[]'`. In Go, set `PluginIDs` to `[]string{}`; in Java, pass `List.of()` for `pluginIds`; most other clients use `[]`. Save the output of Get Bundle Plugins before clearing, and remember that the API can't always restore removed plugins.